A grant-writing service in Go assembles a team of agents, with an advisor among them, on Claude Managed Agents (beta). The code listing the team members compiles on one developer's laptop and is reported as undefined on the build server, although both run Go SDK v2 for API version `2026-10-21`.

The two machines may have different v2 releases. The multiagent roster constructors change in two ways. In v2, both drop their `type_` argument. The latest Go SDK version also removes the final `s` from their names, while older v2 versions keep it:

| Older v2 | Latest |
| --- | --- |
| `BetaManagedAgentsMultiagentRosterEntryParamsOfBetaManagedAgentsAgents` | `BetaManagedAgentsMultiagentRosterEntryParamsOfBetaManagedAgentsAgent` |
| `BetaManagedAgentsMultiagentRosterEntryParamsOfBetaManagedAgentsAdvisors` | `BetaManagedAgentsMultiagentRosterEntryParamsOfBetaManagedAgentsAdvisor` |

The union fields behind them are renamed to match: `OfBetaManagedAgentsAgent` and `OfBetaManagedAgentsAdvisor`. If Go reports one spelling as `undefined` or as an `unknown field`, use the other.